`estimated_tokens`, the streamed estimate of reasoning tokens that the `thinking-token-count-2026-05-13` beta header adds to `thinking_delta` events on the Claude API, depends on the model and on `display`, the setting that controls what thinking text is returned. Claude Opus 5.6 and Claude Sonnet 5.6 send estimates whatever `display` is. Other models send them for every value but `"summarized"`.